**Our infrastructure is split between AWS and Google Cloud. Can both teams use the Claude Managed Agents session event stream, and does it need a special header?**

Both teams have an option, though everything here is in beta. The session event stream of Claude Managed Agents is offered on four platforms, each with beta status:

- Claude API
- Amazon Bedrock
- Claude Platform on AWS
- Claude Models on Google Cloud (Anthropic managed)

That gives your AWS team Amazon Bedrock or Claude Platform on AWS, and your Google Cloud team Claude Models on Google Cloud (Anthropic managed). The beta header for the feature is `managed-agents-2026-04-01`.